**YAML frontmatter: level one of a Claude skill**

The YAML frontmatter in a skill's `SKILL.md` file is the first level of progressive disclosure, the three-level system by which Claude skills load their content. It is always loaded in Claude's system prompt. Its job, according to Anthropic's "Complete Guide to Building Skills for Claude", is to provide just enough information for Claude to know when the skill should be used, without loading all of the skill into context.